A veterinary clinic software company is about to sign its first customers who buy Claude through a cloud provider. Its C# code so far references only the `Anthropic` package, and the lead developer wonders what else to install.

The official Anthropic C# SDK supports each cloud platform through its own NuGet package:

| Platform | Package | Note |
| --- | --- | --- |
| Amazon Bedrock | `Anthropic.Bedrock` | |
| Claude Platform on AWS | `Anthropic.Aws` | Beta |
| Microsoft Foundry | `Anthropic.Foundry` | |
| Claude Models on Google Cloud (Google managed) | `Anthropic.Vertex` | |
| Claude Models on Google Cloud (Anthropic managed) | `Anthropic.GoogleCloud` | Client in beta |

A clinic chain on Microsoft Foundry therefore needs this addition:

```bash
dotnet add package Anthropic.Foundry
```

Amazon Bedrock and Claude Platform on AWS have different packages, so "we use AWS" doesn't settle the choice. Google Cloud likewise has two.